**Phase 4 (Install) of the On-Call Kit**

Install is the final setup phase of Anthropic's On-Call Kit (anthropics/oncall-kit). It begins by verifying that the Slack channel can actually read the repo. Claude then emits each routine as a short, ready-to-paste message with real channel and tool names filled in; a routine is a standing task Claude runs in the channel on a schedule or trigger. A human pastes the messages into the channel one at a time, smallest scope first.